A developer is testing a browser-based racing game in which the car accelerates only while a key stays pressed. A single tap does nothing useful, so she needs a browser action that keeps a key down for a while and then lets go.

The browser toolset in the beta Messages reference of the Claude API has such an action, `hold_key`. Its input type is `BetaBrowserHoldKeyInput`, and it holds a key or key chord down for a duration, then releases it. A chord is a combination of modifiers and a key.

She has no new notation to learn. `hold_key` uses the same key names and the same "+" chord syntax as the browser toolset's `key` action, where a chord looks like "ctrl+a" or "cmd+shift+p". The difference is timing: `key` presses, while `hold_key` presses, waits for the duration and releases.